`/claude-api hillclimb` picks up where `/claude-api build-eval` stops. Both are workflows of the claude-api skill. The build workflow delivers a runnable eval for a Claude app, made of inputs, a runner and a grader, along with a baseline score. If hill-climbing on that eval, that is, improving the app as measured by it, was the reason for building it, `/claude-api hillclimb` is the workflow the user is pointed to at handover.